# Worked example: where advisor tokens go in a Claude Code refactor

A developer runs a long refactor in Claude Code with Sonnet 5.5 as the main model. Partway through, she uses `/advisor` to select Opus 5.5 (`claude-opus-5-5`) as the advisor, a second model that Claude consults at decision points. The advisor tool is deprecated and turns off in January 2027.

**Switching it on.** Toggling `/advisor` mid-session leaves the main model's prompt cache valid. Switching models would not keep the cached prefix intact, but enabling or disabling the advisor does.

**Each consultation.** Suppose Claude calls the advisor three times. On every call the advisor reads the conversation, which consumes tokens at Opus 5.5 rates on top of the Sonnet 5.5 usage. That read is not cached, so the third call processes the full transcript anew and reuses nothing from the first two. The guidance that comes back is cached as part of the transcript on later turns.

**The bill.** Her account type determines how those tokens are charged:

| Account | Advisor usage |
| - | - |
| API billing | Billed at the advisor model's input and output rates |
| Subscription plan | Counts toward the plan's usage limits |
| Subscription plan with a Fable advisor | Bills to usage credits on plans where Fable usage does |

Since the stronger model runs at decision points instead of on every turn, a faster main model with a stronger advisor typically costs less than running the stronger model throughout. She checks `/usage`, whose session totals include advisor usage.

**Switching it off.** When only routine edits remain, she stops using the advisor:

```
/advisor off
```

Choosing **No advisor** in the `/advisor` picker does the same. Setting `CLAUDE_CODE_DISABLE_ADVISOR_TOOL=1` would go further and disable the tool entirely.